**If I have Claude sign a PDF through the PDF Viewer plugin, that counts as a proper cryptographic digital signature, right?**

No. The `view-pdf` skill in the PDF Viewer plugin (GitHub repository anthropics/knowledge-work-plugins) titles its signing workflow "Signing (visual, not certified)" and carries this disclaimer: "This places a visual signature image. It is **not** a certified or cryptographic digital signature." Claude takes an image file of your signature or initials and adds it to the page as an annotation with `type: "image"`, so the result is a picture positioned on the document. The skill also lists certified digital signatures as out of scope and describes its own capability as "image stamping only."